**I added a `key` method to my desktop class and now the constructor throws a configuration error. What did I break?**

Probably nothing beyond a missing option. In the beta computer toolset of Anthropic's Python and TypeScript SDKs, a driver (your desktop-operating class) that implements `type`, `key`, or `hold_key` must be given a `confirm` callable, the function that approves or refuses each call. Construction fails with a configuration error when it's absent, unless `configs` turns those tools off. So either disable them through `configs` or pass `confirm`. Here `MyDesktop` is your driver, `display` your desktop wrapper, and `askUser` your own prompt function:

```typescript
const desktop = new MyDesktop(display, {
  confirm: (ctx) => askUser(`Allow the "${ctx.member}" tool?`)
});
```